**An onboarding conversation about a profile that is already linked**

Two engineers discuss an app that uses Claude Platform OAuth linked billing (beta), where a connection ties a customer's Claude organization to one of the app's user profiles.

**New hire:** A link attempt failed with `user_profile_already_linked`. The description starts `This user profile already has an active connection`.

**Mentor:** Then the profile that we sent is connected to another organization. A profile gets one connection at a time, and a customer's organization gets one connection to our app at a time. The opposite conflict starts `This organization already has an active connection`.

**New hire:** Could we have spotted it before sending the person to approve?

**Mentor:** No. The pushed authorization request succeeds anyway. The error comes later, either on our redirect URI as `error=user_profile_already_linked` with our `state` value, if the person returns, or from the code exchange at the token endpoint, if the connection was made after the approval. It never names the profile that holds the connection.

**New hire:** Has the person been told anything?

**Mentor:** In the organization conflict, when it arrives on the redirect, `auth.claude.com` has already asked them to contact us with this code.

**New hire:** Shall I unlink the profile and retry?

**Mentor:** Not yet, because unlinking stops billing that profile's customer. The person might just be signed in to an account that can't approve for the linked organization. Ask the customer whether they want to move to another organization.

**New hire:** And if they want to stay?

**Mentor:** Keep the connection. If we still need an approval, someone with the Admin or Billing role in the linked organization approves with the same profile. If they want to move, follow the procedure for moving a customer to another organization.